**Pushed authorization request errors and the browser redirect (Linked billing, beta)**

The pushed authorization request is the step from which the approval flow starts in Linked billing, Claude Platform's beta feature that lets a customer approve your app so you can bill Claude API requests to their Claude organization. Its result gates the redirect: when the request fails, don't redirect the customer's browser. Code that builds this flow, including code written by an agent, should check the request's outcome before sending the browser anywhere.